If you exported `GITLAB_TOKEN` and Claude Code's footer still shows nothing for your open merge request, the cause can be that such variables don't count for this check. Put the `glab` CLI on your `PATH` and sign in:

```bash
glab auth login
```

Then restart Claude Code, because it detects `glab` and its login only once each session. Confirm too that you run v2.1.234 or newer and that the remote targets your GitLab host, whether self-managed or gitlab.com. These are the conditions for the `MR !N` badge.